**Pointing one Anthropic PHP client at a particular tracer provider**

*We hold a reference to an OpenTelemetry tracer provider in our PHP service, and I want one Claude API client to use exactly that one. Where does it get passed?*

It goes in the constructor. The Anthropic PHP SDK's `Anthropic\Client` accepts an `openTelemetry` argument, and the `tracerProvider` key in that array tells the client which tracer provider to use:

```php
use Anthropic\Client;

$client = new Client(openTelemetry: ['tracerProvider' => $tracerProvider]);
```

The variable `$tracerProvider` is your provider, for example an instance of `OpenTelemetry\SDK\Trace\TracerProvider`. Both names are camelCase: `openTelemetry` for the named argument and `tracerProvider` for the array key. The setting belongs to the client you construct with it. The same array can also carry a `traces` key, which holds the `contentMode` setting.